Over roughly two years from the time of writing, Anthropic expected far heavier strain on the ways organizations take in, rank and fix vulnerabilities, whether the flaws are in their own code or in vendor software. It therefore told teams to build many more patches, from vendors and from upstream, into their Vulnerability Management planning. In the post "Preparing your security program for AI-accelerated offense," this is the second recommendation, titled "Prepare to handle a much higher volume of vulnerability reports."